**Code review: a hand-written "bash" tool**

A pull request for a coding agent built on the Claude API adds this tool definition, along with a handler that runs whatever arrives in `command` unless it matches a list of forbidden programs.

```json
{
  "name": "bash",
  "description": "Run a shell command",
  "input_schema": {
    "type": "object",
    "properties": {"command": {"type": "string"}},
    "required": ["command"]
  }
}
```

**Comment 1: this is not Anthropic's bash tool.** The name alone does not select it. A custom definition called `"bash"` is just another user-defined tool and has none of the built-in behavior. Replace it with the real declaration:

```json
{"type": "bash_20250124", "name": "bash"}
```

**Comment 2: do not carry the schema over.** The Anthropic-defined bash tool is schema-less, as is the text editor tool. The model already holds the input schema, it can't be modified, and `input_schema` must be left out.

**Comment 3: the handler misses an input shape.** With the real tool, the `input` of Claude's `tool_use` block is either `{"command": "<string>"}` or `{"restart": true}`. Test for `restart` before anything else. When it is present, reset the shell session and send back a confirmation string. In the other case, execute the command and return stdout and stderr combined.

**Comment 4: the forbidden-programs list is the wrong control.** Commands are untrusted model output, and a blocklist is not enough. Invert it into an allowlist that names the executables Claude may run. Also refuse any command that contains a shell operator: `&&`, `|`, `;`, a backtick, or `$()`.

Requested changes: swap the declaration, add the `restart` branch, and replace the blocklist with an allowlist plus operator rejection.